An indie game designer, Lena, already serves a dice display from her JavaScript MCP server at `ui://quickstart/dice`. Nothing in her `roll_dice` tool mentions the display, so a host has no way to know the two belong together.

Linking a tool to its MCP App (interactive UI rendered inside a Claude conversation) takes two changes with the MCP Apps SDK. She replaces `server.registerTool(` with `registerAppTool(server,`. She also adds `_meta: { ui: { resourceUri: DICE_UI } }` to the config, beside `title`, `description` and `inputSchema`.

```js
const DICE_UI = 'ui://quickstart/dice';

registerAppTool(server, 'roll_dice', {
  title: 'Roll dice',
  description: 'Roll `count` dice with `sides` sides each. Returns each roll and the total.',
  inputSchema: {
    sides: z.number().int().min(2).max(100).describe('Number of sides per die (2-100)'),
    count: z.number().int().min(1).max(10).default(1).describe('How many dice to roll (1-10)'),
  },
  _meta: { ui: { resourceUri: DICE_UI } },
}, handler);
```

Here `handler` is her existing async function. The `_meta` entry tells a host that supports MCP Apps which resource renders the tool.